The first automated launch report at Jonah's startup is noisy. As the newly hired product counsel, he suspects the tool has no idea what his team considers risky.

The likely cause is missing calibration. In Launch Radar, the Claude Managed Agent template in anthropics/claude-for-legal, the `risk-classifier` worker reads the user's risk calibration from `../../product-legal/CLAUDE.md`. Without it, the classifier falls back to keyword triggers only, which the README describes as noisy.

Jonah can supply the file in two ways. He can run the command that populates it:

```
/product-legal:cold-start-interview
```

Alternatively, he can hand-author a CLAUDE.md with "Usually blocks / Usually requires work / Usually FYI" tables. The README says to do one or the other before the first scan, so Jonah should fill in the file before he runs another.